The same passage of text can show up once as output tokens and once as input tokens within a single streamed Claude API request. It happens when the first model writes something and a fallback model then takes over: the first model's output count includes that text, and the fallback model's input count includes it again. This is how usage is counted for streams under server-side fallback, the beta feature that retries refused requests on a different model.